Settings for thinking and tool choice carry over from Claude Opus 5.5 to Claude Opus 5.6, so that upgrade has no step for deleting a thinking type or undoing forced tool use, and none for stating effort explicitly. Work remains elsewhere in your Messages API code. Batch jobs need a cap of 128,000 output tokens per request, and fast mode requests need review. Computer use on Amazon Bedrock moves to the toolset, and the tool being replaced is `computer_20251124`.